Kwame, an analytics lead, learns that Claude Code isn't sending one of his database tools to Claude because its full name, `mcp__<server>__<tool>`, exceeds the API's 128-character limit. The tool comes from an MCP server, a server that supplies tools, and he didn't write it.

The fix depends on who controls the names:

- **Server maintainers** shorten the tool's name.
- **People with the server in their MCP configuration** give it a shorter name there, such as `db` in place of `analytics-database`. They then update whatever refers to the server or its tools by the old name, such as permission rules and hook matchers.
- **People whose server is bundled by a plugin** ask the plugin's maintainer to shorten the server or tool name. In that case the full name also includes the plugin name.

Kwame configured the server himself, so he renames it `db` and edits his permission rules.